`mcp_servers` is the body parameter of the beta Update Agent endpoint for Claude Managed Agents on Amazon Bedrock that sets the agent's MCP (Model Context Protocol) servers. It is a full replacement of the existing list, holds at most 20 servers, and requires unique names. Omitting it preserves the list, while an empty array or `null` clears it. Every server must be referenced by an `mcp_toolset` in the agent's resulting `tools`, meaning the tools as they stand after the update, and unreferenced servers are rejected.